To avoid copying code, a developer named Lena linked her reporting plugin into the company's catalog repository from its own separate repository, as a git submodule. Now coworkers can't find it, and their **Plugins** page says "Some plugin files couldn’t load".

Claude Desktop on 3P doesn't fetch git submodules for a plugin marketplace, the repository whose `marketplace.json` lists the organization's plugins. A plugin whose folder is a submodule is therefore missing from the **Plugins** page. Besides that warning, the page can also display "1 configured marketplace couldn’t load".

Lena's fix has two parts. She replaces the submodule with the plugin's actual files, committed as regular files in the marketplace repository. Then, if the marketplace entry's `ref` pins a commit, she updates `ref` so that devices fetch the version containing those files.